An admin introducing Claude Code to a company needs something to announce the launch, something to keep interest going afterward, and answers to common questions. Each need maps to one part of a Claude Help Center resource. For launch day there is one primary message written for both email and Slack, plus versions for an executive sender and for a pilot group. For the period after launch there are twenty tips-and-tricks posts packaged for pasting into Slack or Teams. For recurring questions there is a short FAQ with a directory of links. Together these three parts form the Claude Code communications kit.